A tenant administrator who wants the tenant view of the Claude for Government portal should look at the bottom of the organization admin view, where the footer holds a link labeled **Switch to tenant view**. That same organization admin view is where organization owners arrive on opening the portal. A member without any administrative role arrives somewhere else, on their own account view.